A network defender at a state transportation agency did all of her team's AI work in Amazon's government cloud and wanted to know whether Anthropic's cybersecurity model had reached that environment. It had. On November 30, 2026, Anthropic announced that Claude Mythos 5.2 was available in AWS GovCloud (US). The company said that U.S. public sector security teams could now apply to work with the model for cyber defense, with access running through Amazon Bedrock.

The word "apply" mattered for her planning, since the announcement offered Claude Mythos 5.2 to eligible, verified teams only. The route in was an application to Anthropic's Cyber Verification Program, submitted for the team by its account owner or admin. Her next step was therefore to ask the person holding that role to file it.